**`/v1/organizations/webhooks`**

`/v1/organizations/webhooks` is the collection path for organization webhook endpoints in the Claude API's beta Organization endpoints. Sending `POST` to it creates an organization webhook endpoint, and sending `GET` lists the ones the organization has. Each webhook endpoint also has its own path, ending in `{webhook_endpoint_id}`, where `GET` retrieves it by ID and `DELETE` deletes it.

```
POST   /v1/organizations/webhooks
GET    /v1/organizations/webhooks
GET    /v1/organizations/webhooks/{webhook_endpoint_id}
DELETE /v1/organizations/webhooks/{webhook_endpoint_id}
```